**We pin images in our values files: what changes at upgrade time?**

*Question:* Our Kubernetes install of self-hosted Claude Managed Agents pins its images explicitly. I expect that bumping `release` to 0.20.0 takes care of those pins, or that Helm will at least complain if it doesn't. True?

*Answer:* Don't count on either. Search every values file that you copied to the new archive, server and sandbox alike, for these three keys:

- `image.tag`
- `image.reference`
- `image.references`

Wherever one is set, change it to point to the new images that you built and pushed from the new archive. If you leave a pin as it was, the old images keep running even if Helm reports success, so a clean `helm upgrade` result doesn't prove the new release is live. This edit comes in addition to setting `release: 0.20.0` at the top level of each copy.